Two similarly named tools, `delete_mcp_connector` and `delete_allowed_mcp_connector`, appear as separate entries in one plugin's tool list in the Claude Marketplace; MCP stands for Model Context Protocol. That list also holds `delete_automation`, `delete_block`, `delete_custom_skill`, `delete_folder` and `delete_spreadsheet`, each named for the kind of object it deletes. The plugin offering these tools is Aleph, which connects Claude to a user's live finance data.